**Q:** Every single link attempt on our Claude Platform OAuth app comes back `access_denied`, teammates included. Is there a setting that blocks everyone?

**A:** Yes, look at **Who can link**. If it reads "only" after your organization's name, nobody can link the app, and linked billing (beta) sends `error=access_denied` with your `state` value to your redirect URI. The `error_description` says `the user declined the request`, which won't point you to the setting.

To fix it, open the app's **Settings** tab, select **Any Claude user**, and click **Save changes**. Then send people to approve again with a new pushed authorization request.